Spring stock is arriving at a plant nursery, and each variety needs a printed care card. The developer sketches a Java job in three steps (hand the prompts to Claude, look in later, pick up the text) and wants to know which call belongs to each.

The Message Batches API matches that outline. In the Java SDK, all three methods sit under `client.messages().batches()`:

```java
// 1. Submit; params is a built BatchCreateParams
MessageBatch batch = client.messages().batches().create(params);

// 2. Fetch the current state
batch = client.messages().batches().retrieve(batch.id());

// 3. Read results after the batch has ended
StreamResponse<MessageBatchIndividualResponse> results =
    client.messages().batches().resultsStreaming(batch.id());
```

Step 2 repeats until `processingStatus()` equals `MessageBatch.ProcessingStatus.ENDED`. In the finished job, step 3 belongs in a try-with-resources block. Both later calls take the batch's ID, so the nursery should store `batch.id()` if collection runs in a separate process.